Lukas manages costs for a Munich engineering firm that reports in euros. Building a report on Claude Managed Agents deployments, he asks whether a session's spending cap might come back in euros or in some other currency he must handle.

In the `anthropic_beta_deployments` data source of the Anthropic Terraform provider (public beta), the currency of a deployment's budget is in `budget.limit.max_list_cost.currency`. It is an uppercase ISO-4217 currency code, and `USD` is the only currency currently supported. The accepted set is closed and grows only when a new currency is priced. For now, every budget Lukas reads through this data source carries `USD`, with the paired `amount` in cents, such as "2500" for $25.00. His report can still print the `currency` value beside each amount, since the set may grow if another currency is priced.